Before approving a new dependency, the tech lead of a property-management portal asks how much upkeep it will need. The portal is a .NET application that will use Claude to summarize maintenance requests, and a developer has proposed wrapping the Claude API by hand so that no library update can surprise them.

The Anthropic C# SDK, the `Anthropic` package on NuGet, fits this concern. Backward compatibility in the SDK is taken seriously so that developers can rely on a smooth upgrade experience, and the package generally follows SemVer, where breaking changes go in major versions. Two kinds of incompatible change may still arrive in a minor version: changes to internals that are technically public but not intended or documented for external use, and changes that aren't expected to impact the vast majority of users.

The team installs the package and keeps to documented calls such as `client.Messages.Create`.

```bash
dotnet add package Anthropic
```